A photographer asks Claude to put fourteen pictures into a gallery service at once, and the service's developer sees no matching call in his server logs. Later, an export that lists fifteen files shows up with some missing.

Both symptoms come from file-count limits on Claude connector file transfers, which use the experimental File Uploads and Downloads MCP extension (`io.modelcontextprotocol/files`) and work for connectors added from the Connectors Directory.

An upload, where a tool receives a user's files from Claude, can carry at most 10 files in one call. Claude Code sends up to 8. A call with more files doesn't reach the MCP server, which explains the empty log.

A download, where a tool returns files to Claude, can list at most 10 files in one result. Claude leaves out the rest. The developer keeps each export result to 10 files or fewer.